**What is "Tech Innovation" in Anthropic's skills repo?**

Tech Innovation is a theme in the theme-factory skill, which lives in Anthropic's anthropics/skills repository on GitHub. Its definition is the file `skills/theme-factory/themes/tech-innovation.md`. Skills are folders of instructions, scripts and resources that Claude loads dynamically for specialized tasks, and Tech Innovation is a file inside one such folder.

The file describes it as "A bold and modern theme with high-contrast colors perfect for cutting-edge technology presentations." Below that description it gives a color palette, a font for headers, a font for body text, and a list of the kinds of content the theme suits best.